**I clicked "Allow all for this website" but Cowork asked again**

*I figured that was a permanent approval for the whole domain. Why am I still getting prompts?*

The approval is narrower than that. In a Cowork task on your computer, **Allow all for this website** lets Claude fetch the current link and later links to the same host name, in this task only, until Claude Desktop restarts. A subdomain counts as a different website, so allowing `example.com` doesn't cover `docs.example.com`.

Your organization's settings can narrow it further. If an admin requires a prompt before each fetch, the button might cover only the current link. Some prompts don't offer the button at all. This is the behavior of the latest Claude Desktop version, and earlier versions can differ.